**How do I know if Code Review skipped my REVIEW.md on a pull request?**

Look at the Code Review check run. The Claude Code 2.1.285 release improved that check run so it says when your repository's REVIEW.md wasn't applied. The release notes give two examples of when this can happen: on a very large pull request, or when REVIEW.md is a symbolic link, meaning a file that points to another path. These are examples rather than a full list, so read the check run whenever you want to confirm whether the file was used.